The tax-season-organizer skill in Anthropic's Small Business plugin shows, in its quarterly estimate example, how to get from annual liability to the next payment. Total estimated annual liability is self-employment tax plus federal income tax: USD 20,064 + USD 29,033 = USD 49,097. Payments already made are subtracted, here USD 2,000 for Q1, leaving USD 47,097. That remainder is divided by the number of remaining quarters, which is 3 when estimating Q2, giving USD 15,699 per quarter, or about USD 15,700.